**Did every MCP SDK support 2020-12 when it became the default?**

Not every SDK was confirmed ready when JSON Schema 2020-12 was proposed as the default dialect for schemas inside Model Context Protocol (MCP) messages. The Python SDK was already compatible and the Go SDK had implemented the dialect, but SDKs in other languages might have needed changes. The expectation, not a confirmed result, was that simple or ready-made ways to add support should exist. This assessment appears under "Other SDKs" in SEP-1613, created 2025-10-06 and since marked Final.